**Don't drop the error stream when reporting back to Claude**

An application that captures only standard output loses whatever a failing command wrote to standard error. When Claude has asked for a shell command through the Claude API, both streams belong in the reply, combined in one `tool_result` block. Claude reads that block and then either continues with a further command in the same session or finishes with a text answer. This return step is part of every call to the bash tool, whose current version is `bash_20250124`.